For an outside service that uses HTTP Basic authentication, a Claude Tag Bundle can hold the username and password as a credential. The username must be between 1 and 512 bytes long, while the password may be empty or as long as 8,192 bytes. Neither can be read back, because the Claude API never returns them. The matching object in the beta Update Bundle Credential endpoint is `BetaClaudeTagBundleCredentialBasicAuthParam`, with `type: "basic"` and the fields `username` and `password`.